When auto mode in Claude Code denies something, the reason has been visible since release 2.1.193 of June 25, 2026, which put it in the transcript, in the denial toast and among the recent denials under `/permissions`. That release also let users widen what the auto-mode classifier sees. To send every Bash or PowerShell command to the classifier, rather than just those fitting arbitrary-code-execution patterns, it added the setting `autoMode.classifyAllShell`.